**Q: Could we keep our older computer use tool version for a while after upgrading to Claude Sonnet 5.6, and migrate it next quarter?**

That won't work, because Claude Sonnet 5.6 answers every earlier computer use tool version with a 400 error. Its computer use support comes through the `computer_toolset_20260801` toolset, so the migration has to ship with the model upgrade.

The work breaks down like this:

1. Put the toolset in place of the old tool, and delete the old tool's beta header.
2. Revise the request and your agent loop. The toolset lets Claude Sonnet 5.6 send several actions in one turn, so the loop has to handle more than one.
3. Take out any `fine-grained-tool-streaming-2025-05-14` beta header, which also causes a 400 error with the toolset.